**What do MagicSchool's engineers actually do with Claude Code day to day?**

Usage varies widely across the team, according to Chris Rohlfs, Staff Data Scientist for AI Trust, Safety, and Quality at the K-12 AI platform MagicSchool. He gave Anthropic three examples. Some engineers hook Claude Code up to Notion and Linear for project management. Rohlfs himself uses it to create and simplify documentation, or to check that content follows the company's style guides. And some team members have assigned tickets to Claude Code, which it handled without incident. That last example carries a limit: Rohlfs described those tickets as simpler and low-stakes.